The feature path is the calculation route for machine hours in quote-build, a skill of the Claude for Manufacturing plugin. It always runs where a confirmed geometry estimate exists, whether or not Fusion is connected, and works operation by operation from the estimate's `features` rows. Setup hours are taken from the operation's machine class in the `Machine classes` table, and tool changes are count × `Tool change min`; both carry their basis tag. Outside processes have no machine time, and their lead time, such as "black oxide, 5 working days per lot", goes to the date check.